In self-hosted Claude Managed Agents, a proxy, firewall, or model gateway on the path to or from your server creates extra work when you upgrade from release 0.16.0 or earlier. The work falls into two directions. Traffic to your server involves path rules and, on Kubernetes, the address used by the dispatcher, the component that manages sandboxes. Traffic to your inference provider involves what the intermediary adds to, filters from, or rejects in model calls. Requests in either direction can fail on the new release until these points are handled.